**Any tooling to find which code breaks the prefix check?**

*Big repo. Something edits our Claude API requests to Claude Fable 5.2 and triggers "The block is bound to a different conversation". Can a tool locate it?*

Claude Code can help. Begin by updating it:

```text
claude update
```

Next, open Claude Code in the repository that holds your integration and run:

```text
/claude-api preserved-thinking-migration
```

That command is for finding where your code makes the change that fails the preserved-thinking prefix check, the test that rejects a thinking block when content before it was altered after Claude produced it. Check the 400 message too, as it can say what changed. Looking by hand is also an option. When you've found the spot, stop making the change there.